**In nginx I'd route by URL path, like `/search` and `/billing`. Do MCP servers behind a Claude Platform tunnel get split up that way too?**

Routing in an MCP tunnel is based on hostname. Every private MCP server that you put behind the tunnel is exposed as one subdomain under your tunnel domain. When a request arrives, the proxy (Anthropic's routing component, running in your network) uses the hostname to choose the server that receives it. Your search server and your billing server would therefore each have a subdomain of their own.

The canonical term for such a server is upstream MCP server. It also appears as upstream, routed MCP server or tunneled MCP server. MCP tunnels on Claude Platform are in research preview.